Low effort on `claude-opus-5-6` is the combination that the Field monitor template, a Claude Managed Agents quickstart that writes weekly what-changed briefs, chooses for its agent. Both values sit together under one frontmatter key in `agent.md`. The model identifier goes in `id`, the effort value goes in `effort`, and the parent key that groups them is `model`:

```yaml
name: Field monitor
model:
  id: claude-opus-5-6
  effort: low
```